# Setup review: a Claude workspace that keeps hitting length limits

A colleague asked for comments on how they use Claude for grant writing. Their chats keep reaching the length limit, which caps how long one conversation can become and comes from the context window, Claude's working memory for a single chat.

**Finding 1: everything goes into one chat.** All background material sits in a single long conversation. After hitting a length limit, you can start a new conversation or turn to a feature like projects. A project suits this volume of material because it uses retrieval-augmented generation (RAG), loading only relevant content into the context window.

**Finding 2: the draft project instructions mix purposes.**

```
We are a community garden nonprofit applying for grants.
Write in plain language. Act as our grant editor.
Today, rewrite the budget paragraph of the spring application.
Then shorten the cover letter.
```

The first two lines belong here, as they give general context, a key guideline and Claude's role. The last two are task-specific and should be reserved for the chat. Concise instructions leave more context space for the work.

**Finding 3: stale files are on the upload list.** Several are applications that nobody actively uses anymore. Leave those out, and clean up unused project files regularly to maximize context space and optimize usage limits.

**Finding 4: every tool is on.** Tools and connectors are token-intensive. Turn off connected apps when a conversation has no use for them, and ask Claude not to search the web unless current information is needed. Both the context window and usage limits benefit.